Sixty fields come back each time a hardware store's agent asks whether a drill is in stock: supplier notes, audit timestamps, cache keys and an internal row pointer. The developer simply forwards whatever the inventory service produces to the agent, which runs on `claude-opus-5-6`.

With a custom tool in Claude Managed Agents (beta, header `managed-agents-2026-04-01`), your code performs the operation and returns the result, so trimming that result is up to you. Include only the fields Claude needs to determine its next step. Bloated responses waste context and make it harder for Claude to extract what matters.

Identifiers deserve the same care. Return semantic, stable ones such as slugs or UUIDs in place of opaque internal references. For the stock question, a short result is enough:

```json
{"product": "cordless-drill-18v", "in_stock": 4, "aisle": 12}
```